Months ago, a solar-panel monitoring company saved an inverter vendor's key without restricting its placement. The vendor's client sends it only in a header, so the developer wants to switch off payload substitution. Her draft first reads the current settings and resends all of them, for fear of resetting the header flag.

The read-then-resend step is unnecessary. In Claude Managed Agents (beta), updating an `environment_variable` vault credential merges the fields of `injection_location`, the object that says where the secret replaces its placeholder, one at a time:

```json
{"injection_location": {"body": false}}
```

This turns off body substitution, and `header` keeps its existing value. Creation differs: there, a field left out of the object defaults to `false`. If `header` were already off, this update would return a 400, because one location must stay enabled. Running sessions pick up the change on subsequent outbound requests without restarting.